**HTTP 404 from Claude Desktop, connected to Claude Models on Google Cloud (Anthropic managed). I've retyped the model name twice. What else could it be?**

The model ID is only one of four things to verify when Claude Desktop on 3P reports HTTP 404 with this provider. Confirm that the Google Cloud project ID is correct, that the Claude workspace ID is correct, and that the model ID is correct. Models are listed by their full ID, for example `claude-sonnet-5-5`. The fourth check is access: your organization must have access to the model that you're requesting. Since your model ID is probably spelled properly by now, look at the project ID, the workspace ID, and your organization's model access next.